A team that wants Claude to reason less and spend fewer tokens, without needing an exact figure, has a steering control in the Claude API. A team that must never exceed a fixed number of output tokens needs a different one. The strict limit comes from `max_tokens`, which bounds thinking plus response text. The softer control, which shapes how deeply Claude thinks and cuts token usage when lowered but guarantees no count, is the `effort` parameter.